Compaction that keeps recent turns, or keep-tail compaction, is a beta feature of the Claude Messages API built on on-demand compaction. On-demand compaction asks the API to summarize conversation messages into a block. The keep-tail variant applies that summary to the older turns only. The most recent turns then follow the summary word for word, so Claude reads a condensed account of the early conversation and the exact text of the latest exchanges. Requests enable the feature with the beta header `compact-2026-09-04`.